**A trip-planning agent with validated tool parameters**

Planning a trip takes several steps, such as finding flights and finding a hotel, and each function needs correctly typed arguments. In the Claude API's Python SDK, define one tool per function, each with a separate `input_schema`, `required` list and `"additionalProperties": False`. Then enable strict tool use, which enforces those schemas, by adding `"strict": True` to both definitions.

```python
import anthropic

client = anthropic.Anthropic()

response = client.messages.create(
    model="claude-opus-5-6",
    max_tokens=1024,
    messages=[{
        "role": "user",
        "content": "Help me plan a trip from New York to Paris for 2 people, departing June 1, 2026",
    }],
    tools=[
        {
            "name": "search_flights",
            "strict": True,
            "input_schema": {
                "type": "object",
                "properties": {
                    "origin": {"type": "string"},
                    "destination": {"type": "string"},
                    "departure_date": {"type": "string", "format": "date"},
                    "travelers": {"type": "integer", "enum": [1, 2, 3, 4, 5, 6]},
                },
                "required": ["origin", "destination", "departure_date"],
                "additionalProperties": False,
            },
        },
        {
            "name": "search_hotels",
            "strict": True,
            "input_schema": {
                "type": "object",
                "properties": {
                    "city": {"type": "string"},
                    "check_in": {"type": "string", "format": "date"},
                    "guests": {"type": "integer", "enum": [1, 2, 3, 4]},
                },
                "required": ["city", "check_in"],
                "additionalProperties": False,
            },
        },
    ],
)
```